**Which block gets the marker when the newest message has several?**

Only the final one. When a user's latest message to the Claude Messages API holds two text blocks, the conversation is cached incrementally by marking the second:

```python
{
    "role": "user",
    "content": [
        {"type": "text", "text": "Good to know."},
        {"type": "text", "text": "Tell me more about Mars.",
         "cache_control": {"type": "ephemeral"}},
    ],
}
```

Previous turns need no marker. One more goes on the long system prompt block, so that the next request adds it back if it was evicted after more than 5 minutes without use. Together these are the two explicit `cache_control` breakpoints of the multi-turn prompt caching pattern.